`refused inner TLS handshake` is a proxy log error for MCP tunnels in Claude Enterprise. The log line includes a `tunnel_domain` value. Compare it with the tunnel's page, which an Owner opens from **Organization settings > Tunnels** in claude.ai. If the two differ, follow the procedure to correct the wrong tunnel domain or ID. On a research preview tunnel, these steps apply only from release 3.0.0.